Two conditions make an item on an international expansion tracker overdue: the due date is in the past, and the item remains `open` or `in-progress`. When both hold, Claude raises a warning that names the item, the date it was due and the person or party listed as its owner. This rule belongs to `expansion-update`, a skill that Anthropic publishes in the employment-legal plugin of its claude-for-legal GitHub repository.